Every Claude Managed Agents session needs to know which configuration its container should be built from. The developer supplies that answer at session creation by naming an environment, meaning a saved template for spinning up containers. The value that carries the reference is `environment_id`, and it is mandatory: the platform requires it in order to create a session.